A user who finishes Step 4 of Anthropic's clinical-trial-protocol skill has every protocol section drafted, yet the sections still sit in separate waypoint files. The closing notes for that step state that final concatenation is still to come and that the user must move on to Step 5 to get a single document. In this skill, which belongs to the healthcare plugin in the anthropics/healthcare GitHub repository, Step 5 creates that combined protocol as `waypoints/protocol_complete.md`.